**An `attachment`-only scan leaves gaps in Inference hooks**

`attachment` blocks carry a file's text when it is available, but they are not the sole route for document text in an Inference hooks transcript (Claude Enterprise only). The same kind of content can come in `text` blocks or `tool_result` blocks, so a policy should check all three. There is also a case with less to see: if Claude gets only an attachment's file path, the transcript holds just the text that tools return from that file.